Reviewing a colleague's HubSpot integration, Hannah, a backend engineer, finds URLs containing short codes such as `0-3` and `0-48` where she expected words. She wants to know what they point at and whether they behave differently.

These are HubSpot object type IDs. The hubspot-api reference in Anthropic's claude-tag-plugins repository says they are interchangeable with names in the URL, so these two requests list the same thing:

```
GET /crm/v3/objects/deals
GET /crm/v3/objects/0-3
```

The IDs are: contacts `0-1`, companies `0-2`, deals `0-3`, tickets `0-5`, products `0-7`, line_items `0-8`, quotes `0-14`, communications `0-18`, feedback_submissions `0-19`, tasks `0-27`, notes `0-46`, meetings `0-47`, calls `0-48`, emails `0-49` and leads `0-136`. Hannah's two codes therefore refer to deals (`0-3`) and calls (`0-48`).